**`production_wo` and `maintenance_wo`**

`production_wo` and `maintenance_wo` are separate optional fields in the claude-for-manufacturing plugin's downtime record. `production_wo` is the normalized production work order that the stoppage interrupted, when known, and it is paired with `production_wo_verbatim`, which is null whenever `production_wo` is null. `maintenance_wo` is the maintenance ticket, if one exists, and is never named `work_order`. The contract's worked example shows all three:

```yaml
production_wo: WO-88240
production_wo_verbatim: "88240"
maintenance_wo: LMB-14103
```